**Self-test: cloud clients and help resources in the Anthropic Rust SDK**

The exercises cover the `anthropic` crate, the beta Rust library for the Claude API. To use a cloud client, you turn on the platform's Cargo feature (an optional part of the crate) and import its module from `anthropic::platforms`.

**Exercises**

1. Which platform does this code target, and which feature does it need?

```rust
use anthropic::platforms::vertex;

#[tokio::main]
async fn main() -> anthropic::Result<()> {
    let client = vertex::ClientBuilder::from_env()
        .region("global")
        .project("my-project")
        .build()?;
    Ok(())
}
```

2. A team uses the Anthropic managed offering of Claude Models on Google Cloud. Name the feature and the module.
3. Write the command that adds the Microsoft Foundry client.
4. You suspect that a feature exists, but the table on the SDK's documentation page doesn't show it. Where do you look?
5. You have an idea for improving the SDK. Where does it go?

**Answers**

1. It targets the Google managed offering of Claude Models on Google Cloud, and it needs the `vertex` feature.
2. The feature is `google-cloud`, with a hyphen. The module is `google_cloud`, with an underscore.
3. The command is `cargo add anthropic --features foundry`, and the module to import is also called `foundry`.
4. Open the crate's reference on docs.rs, https://docs.rs/anthropic, which lists the features missing from that table.
5. Open an issue in the SDK's GitHub repository, https://github.com/anthropics/anthropic-sdk-rust. Questions and bug reports take the same route.